**`mcp__<server-name>__<tool-name>`**

`mcp__<server-name>__<tool-name>` is the naming pattern for Model Context Protocol (MCP) tools in the Claude Agent SDK. The `<server-name>` part is the name the server is registered under, for example its key in `mcpServers`, and `<tool-name>` is the tool's own name. A `list_issues` tool on a server registered as `github` is therefore `mcp__github__list_issues`. Both `allowedTools` and MCP permission rules take names in this full form.

```typescript
allowedTools: ["mcp__github__list_issues"] // TypeScript
```